**Walk me through what happens at runtime when a Managed Agents session hits an MCP server through a `wag` credential. I want to know which steps my code runs.**

Your code runs none of them. With workload authorization grants (beta, by request, in Claude Managed Agents), Anthropic handles the runtime flow:

1. When the session calls the MCP server, Anthropic signs the grant, a short-lived JSON Web Token (JWT) identifying the agent and your organization.
2. Anthropic sends the grant to the MCP server's authorization server and receives an access token.
3. Anthropic calls the MCP server with that token.

Your work happens once, beforehand: add a `wag` credential to a vault, then register the issuer URL from the response with the MCP server's authorization server.